A product counsel at a software firm opens a proposed policy fix and finds a warning at the very top, above everything else. He asks what triggered it.

The draft came from the `policy-redraft` skill in the regulatory-legal plugin of Anthropic's claude-for-legal repository. When a rule's status cannot be verified, the skill tells Claude to place this banner above the work-product header:

```
⚠️ RULE STATUS UNVERIFIED — I could not confirm this rule is currently in force. Final rules are frequently stayed, enjoined, delayed, or rescinded after publication. Do not apply this redraft until you confirm the rule's status at the Federal Register docket or with outside counsel.
```

Every effective or compliance date in the redraft is also tagged `[effective date per published rule — status unverified]`. His next step is to confirm the status at the docket or with outside counsel before applying anything.